**`/claude-api preserved-thinking-migration` in Claude Code**

`preserved-thinking-migration` is a subcommand of Claude Code's bundled `/claude-api` skill, included in v2.1.282 or later. It finds the edits an integration makes to earlier turns, to its system prompt or to its tool list that invalidate preserved thinking blocks. It measures how much reasoning each edit drops, then proposes fixes one at a time and re-measures after each change.

```text
/claude-api preserved-thinking-migration
```